Will old data move under the customer's key after an AWS KMS key is brought to Claude Platform? It won't, since existing data remains under Anthropic's key. For that reason, a new workspace is the ideal place to start with customer-managed encryption keys (CMEK). New or old, the chosen workspace must be one that retains data.